Before sending the next message in a multi-turn Claude chat, an app should confirm that the history holds nothing from a stream that a safety classifier stopped. Resending that exchange to the model that refused it, whether `claude-opus-5-6` or any other Claude model, brings further refusals on later requests. The stream's final `stop_reason` of `"refusal"` tells a Messages API app when to act. The piece to cut out is the declined turn from that streaming refusal.